While designing a data pipeline, Leila wants parallel helpers in Claude Code, but she cannot tell whether those helpers would talk among themselves or only answer to her main session.

That depends on which of two Claude Code features she uses. A subagent has its own context window, returns a result to the caller, and is managed entirely by the main agent. One exception applies: subagents that Claude named when it spawned them can also message each other.

Teammates in an agent team have their own context windows too, but they are fully independent. They message each other directly and coordinate themselves through those messages, plus a shared task list for agents that have the Task tools.

If Leila wants helpers that organize themselves, she needs an agent team, which is experimental and requires `CLAUDE_CODE_EXPERIMENTAL_AGENT_TEAMS=1`. If the main agent should direct everything, subagents do that.